Suppose a team runs a self-hosted Claude Managed Agents worker that passes its own tools to `tool_runner()`, and the worker image still carries an older SDK release. Before changing how one of those custom tools is configured, the team should check which value it plans to set. An upgrade of the SDK serving that tool has to come first whenever the new value is `auto` or `always_ask`.